Three branch managers at a bike rental chain are each asked to write up a routine. One can explain hers from memory, one has an old checklist saved in a file, and one has nothing beyond the words "end-of-season fleet sale". All three can use the `/process-doc` command in Anthropic's Operations plugin, because it accepts three kinds of starting point. A user can describe the process, paste existing docs, or give only the process name. In the last case the skill has Claude ask the right questions, so the third manager can begin with this:

```
/process-doc end-of-season fleet sale
```

Whichever route the manager takes, the skill then tells Claude to produce a complete standard operating procedure (SOP) for the process.